Looking for an endpoint to configure a container directly in Claude Managed Agents turns up nothing, because the Container concept has no API endpoint. A container is the workspace in which an agent's tools execute, and it is provisioned from a template. To define how that provisioning is configured, a developer works with the template, which is called an Environment and lives at `/v1/environments`.